**`CLAUDE_CODE_ENABLE_TELEMETRY` and `OTEL_` variables beside the console**

`CLAUDE_CODE_ENABLE_TELEMETRY` and the `OTEL_` variables configure Claude Code's OpenTelemetry export in managed settings. An organization that keeps managed settings on computers beside the Enterprise Admin Console leaves these variables in them until each computer has Claude Code 2.1.331. The version to wait for is 2.1.336 on a computer that uses `allowedAdminConsoleOrgUUIDs`. Earlier versions export only where these variables say.